**Q: Need to rewrite my system prompt in a conversation that's already compacted with recent turns retained. What's the cost, and is there a clean route?**

With on-demand compaction on the Claude API (beta `compact-2026-09-04`), changing `system` or `tools` afterward has one possible cost: it can invalidate the thinking in the kept turns, the ones that follow the `compaction` block. It has no other effect, and the block itself is still accepted.

The clean route leaves no kept thinking to lose. First compact the whole conversation, keeping no turns, under the current `system` and `tools`; since you already have a block, that request starts with it. On the next request, send only the newest block first, add the new `user` turn, and use the new system prompt or tool list.